**If we go over the member cap on a Claude Enterprise grant, only the extra people get locked out, correct?**

No, everyone in the role loses access. Some grants, which are programs that Anthropic issues to a Claude Enterprise organization, have a member cap. When a role would go over it, the role editor shows this warning: "This role will exceed the member cap of … for the … grant. Everyone in this role will lose access until the member cap is restored."

To fix it, reduce the members in the groups of the roles that have this grant. You can see a grant's requirements, such as a member cap, under Organization settings > Grants.